**Safe Upgrade Checklist for the Zoom Probe SDK: first two steps**

The Safe Upgrade Checklist in the Zoom plugin's Probe SDK reference opens with version tracking. Its first item is to pin and record the current and target version of this package:

```
@zoom/probesdk
```

The second item is a comparison of three things: the get-started docs, the API reference and the behavior of the sample repo. The checklist belongs to the partner-built Zoom plugin for Claude, published in Anthropic's knowledge-work-plugins GitHub repository.